Students at a chess club run a small blocking Java program that prints Claude's commentary on a game word by word. The club also wants each full commentary kept in its archive, and the current workaround sends the request twice, once for display and once for storage.

A single synchronous stream in the Anthropic Java SDK can do both. A `MessageAccumulator` collects stream events into a complete `Message`. Adding `Stream.peek()` to the pipeline feeds it every event, while the later steps pick out the text deltas, the small additions of text, and print them:

```java
MessageAccumulator messageAccumulator = MessageAccumulator.create();

try (StreamResponse<RawMessageStreamEvent> streamResponse =
         client.messages().createStreaming(createParams)) {
    streamResponse.stream()
        .peek(messageAccumulator::accumulate)
        .flatMap(event -> event.contentBlockDelta().stream())
        .flatMap(deltaEvent -> deltaEvent.delta().text().stream())
        .forEach(textDelta -> IO.print(textDelta.text()));
}

Message message = messageAccumulator.message();
```

`createParams` is a `MessageCreateParams`, and `IO.print` is JDK 25 style. The `message()` call comes after the stream has ended.